# How to repair the host settings file for Claude Desktop SSH remote sessions

Use this procedure when Claude Desktop shows `Couldn't start Claude Code on <host>` with the text "Send the details to your IT team so they can fix the settings file on `<host>`." The file is `/etc/claude-desktop-ssh/settings.json`, which sets a time limit on the host. Until the file and the folders above it meet the conditions for setting that limit, the remote server (Claude's SSH helper on the host) starts no new engines, the Claude Code processes that run sessions.

**Warning:** leave `chown` and `chmod` off the existing file, even if the details suggest them. An account that has the file open can keep writing to it.

Select **View details**, then work through these checks in order.

1. **Only the contents are wrong.** Write the file again with your own number, and stop.
2. **A file system is named.** A different owner or mode won't help. If `/` or `/etc` is on that file system or shows uid 65534, or a 9p share is named, a replacement folder won't help either. Follow the details or remove the file, and stop.
3. **The owner or mode of `/` or `/etc` is mentioned.** Find out whether any account besides root owned that folder or could write to it. If one did, treat the host as compromised and end the repair. If not, correct that one folder's owner and mode without `-R`, and don't alter the other folders that the details name.
4. **Replace all of `/etc/claude-desktop-ssh`** if the details mention an owner, a mode, a symbolic link, a file system, a file that isn't a regular file, or a file or folder outside it other than `/` and `/etc`. Another account may have been able to change its contents.